**Q: After a team run finishes, I'd love a quick overview of how long it took and which agent did what. Does the Claude Cookbook latency notebook have something for that, or should I write my own?**

It has one. The Python notebook "Multi-agent teams under latency pressure and budgets" (September 18, 2026) defines `print_summary(result)`, which takes the dict that `run_team` returns:

```python
result = await run_team(QUESTION, latency_pressure=True)
print_summary(result)
```

The output gives the answer with the wall-clock seconds, the latency budget if the run had one, and the number of helpers spawned. Below that come each agent's tool-call counts and a total of task-tool calls. In the smoke test, which has no task tools, the header read "ANSWER after 9s wall-clock, 4 helper(s) spawned" and the total was 0.